**Review comments on a draft Claude Enterprise cap table**

**Draft line: "Support group cap = one shared budget, scaled to headcount."**
This misreads the feature. In Claude Enterprise, a group cap is a per-member limit, not a pooled budget that the group shares, and it isn't necessarily proportional to headcount. Size it by asking how much one member of the group typically needs, then let membership assign it.

**Draft line: "Tier numbers are this year's targets."**
Consumption tiers (light, standard and power) need numbers with a source: the organization's usage history, or the account team's sizing guidance if available. Add the date each number was set, and describe it as an opening figure that will be adjusted. Please also confirm that the numbers respect both bounds, namely the organization ceiling (the monthly total the budget owner holds) and the surfaces each group actually gets.

**Draft line: "New team, no history: approve small increases as they come in."**
Starting tight is right when usage is genuinely unknown, as with no history or new surfaces. The follow-through is what needs changing. Treat the requests as usage evidence, and once the first month supports it, re-base the group's cap to observed usage instead of approving one small increment after another.

**Draft line: "Finance: handle month-end with emergency approvals."**
Month-end analyses and seasonal load are foreseeable, so plan room for them. Either set a higher cap for the group, or add per-member overrides (individual limits) for the spike and remove them once it has passed.